A buy-side review of a healthcare or life sciences company may need columns that a general contract table lacks: whether a BAA is present, regulatory filing obligations, FDA correspondence and clinical trial obligations. A tech or IP-heavy target raises a different set, namely model training rights, data rights, API access, open source restrictions and source code escrow. Both lists appear as common deal-type additions in Anthropic's claude-for-legal repository, in the tabular-review skill's M&A diligence column reference, `references/ma-diligence-columns.md`.